**Unzipped the scvi-tools skill for Claude Code. How do I know it got picked up?**

Start Claude Code and run this command:

```
/skills
```

Look for scvi-tools in the list it shows. This check is the last step of installing the scVI-Tools skill bundle, the single-cell analysis skill, in Claude Code. It comes after you have downloaded the skill's ZIP file and unzipped it on your own computer into a new folder named `scvi-tools` inside `~/.claude/skills/`, so that the skill's `SKILL.md` file is at `~/.claude/skills/scvi-tools/SKILL.md`. With the files in that place, launch Claude Code and confirm that the name is listed.